A revenue dashboard shows odd numbers, and Diego, a finance analyst, needs to learn where they came from. His colleague on the warehouse team has the opposite question: she plans to change a table and wants to know what depends on it. Their company catalogs its data in DataHub.

Both questions are about lineage, the way data flows between systems. The `datahub-lineage` skill in the DataHub Skills plugin, available from the Claude marketplace, is built for them. It is used to explore lineage, trace data dependencies, perform impact analysis, find root causes, map data pipelines and understand how data flows between systems. Diego's search for the origin of the bad numbers is a root cause question. His colleague's check before changing the table is impact analysis, and the same skill handles both requests.